**Receiving a screen share in the Zoom Video SDK for Web: two methods compared**

The Zoom plugin for Claude, a partner-built plugin in the anthropics/knowledge-work-plugins repository, includes a screen share guide for the Zoom Video SDK for Web. The guide describes two ways to display a screen that another participant is sharing. Both react to the `active-share-change` event, which fires when someone starts or stops sharing, and both call methods on the media stream returned by `client.getMediaStream()`.

The first method is canvas-based and is labeled legacy. The app supplies a canvas, and `startShareView` renders the share into it:

```javascript
const receiveCanvas = document.getElementById('share-view-canvas');
await stream.startShareView(receiveCanvas, userId);
```

The second is VideoPlayer-based and is the recommended method for SDK 2.2.10 and later. Here `attachShareView` returns a VideoPlayer element, which the app places on the page:

```javascript
const element = await stream.attachShareView(userId);
document.getElementById('share-container').appendChild(element);
```

Cleanup differs as well. A canvas-based view ends with `stopShareView()`, while an attached view ends with `detachShareView(userId)`, after which the returned element or elements are removed.

Whichever method an app picks, screen share is treated differently from video. Shared content goes in its own canvas or container, separate from the one that shows video, which in these examples means `share-view-canvas` or `share-container`.

Receiving is one of two distinct operations; the other is sending, done with `startShareScreen`. An app that also lets its user send has another event to watch. The host may force that user to stop sharing, so the guide says to handle `passively-stop-share`, which fires in that situation.